**Q: Which targets are off limits under the Binder Gauntlet declared use case?**

The template statement in Anthropic's Binder Gauntlet guide (anthropics/life-sciences on GitHub) has an exclusions paragraph that opens with "We will not". In it the adopting organisation commits not to design binders, inhibitors or mimics for three groups: toxins; proteins of human, animal or plant pathogens; and any agent or activity that the institution handles under enhanced containment. A further commitment concerns requests rather than targets. The organisation will not ask for modifications intended to increase the toxicity, transmissibility or host range of anything. The declared use case is the statement of intended work against which the access program reviews the organisation's traffic.